**Q: There are thousands of survey comments in a Python list. Surely I don't write out a batch request for Claude by hand for each one?**

A list comprehension generates them. Run it over `enumerate()`, so that the index supplies each `custom_id` (your label for a request) and the item supplies the prompt:

```python
import anthropic
from anthropic.types.message_create_params import MessageCreateParamsNonStreaming
from anthropic.types.messages.batch_create_params import Request

client = anthropic.Anthropic()

requests = [
    Request(
        custom_id=f"classify-{i}",
        params=MessageCreateParamsNonStreaming(
            model="claude-haiku-5-5",
            max_tokens=1024,
            messages=[{
                "role": "user",
                "content": f"Classify as positive/negative/neutral (one word): {text}"
            }]
        )
    )
    for i, text in enumerate(comments)
]

batch = client.messages.batches.create(requests=requests)
```

Each `Request` wraps a `MessageCreateParamsNonStreaming` with `model`, `max_tokens` and `messages`, and the whole list goes to the Message Batches API in one `create()` call. A single batch holds up to 100,000 requests or 256 MB.